Only one value needed changing in one of the workflows audited for Anthropic's archived riv2025-long-horizon-coding-agent-demo repository. Its bucket names and role ARNs appeared, in the words of LEARNINGS.md, to use `${{ vars.* }}` or `${{ secrets.* }}` correctly, but the region was fixed at the top level as `AWS_REGION: us-east-1`. LEARNINGS.md marks that line must-fix and says to swap it for `AWS_REGION: ${{ vars.AWS_REGION }}`, which takes the value from a repository variable. The workflow with this lone hardcoded value was `deploy-infrastructure.yml`.